**Claude Code SSH sessions**

SSH sessions run Claude on a machine that you can log in to with `ssh`, such as a dev box or a cloud VM. To set them up, add an SSH connection. You then start a session from the **Code** tab in Claude Desktop and pick your remote machine. In Claude Code, SSH sessions are best for code that lives on a remote machine, or for tasks that can keep running after you close your laptop.